Keeping a copy of local session tags up to date takes polling. For Claude Code and Cowork sessions on users' machines in an eligible Claude Enterprise organization, query the Claude Compliance API's local session list repeatedly, and set each run's `updated_at.gte` bound a few minutes before the previous run's start time so that the windows overlap. Watching for a tag-change event doesn't work, because changes to these tags are not recorded in the Compliance API's Activity Feed.